When an employee changes teams, Diego's internal Go tool has to inspect that person's entry in an Anthropic workspace, then either modify it or take the person out. He copied an earlier call that started with the workspace ID and wonders whether that carries over.

It does not. In the Anthropic Go SDK, `Get`, `Update` and `Remove` on `client.Organization.Workspaces.Members` take `userID string` as the positional argument, not the workspace ID. All three target /v1/organizations/workspaces/{workspace_id}/members/{user_id}. `Get` uses GET with `anthropic.OrganizationWorkspaceMemberGetParams`, `Update` uses POST with `anthropic.OrganizationWorkspaceMemberUpdateParams`, and `Remove` uses DELETE with `anthropic.OrganizationWorkspaceMemberRemoveParams`. The first two return `*anthropic.WorkspaceMember`, while `Remove` returns `*anthropic.OrganizationWorkspaceMemberRemoveResponse`.

```go
var query anthropic.OrganizationWorkspaceMemberGetParams // populate before calling
member, err := client.Organization.Workspaces.Members.Get(ctx, userID, query)

var body anthropic.OrganizationWorkspaceMemberRemoveParams // populate before calling
removed, err := client.Organization.Workspaces.Members.Remove(ctx, userID, body)
```